**Someone turned off an OIDC federation rule for one of our workspaces. Does the Claude Compliance API show that?**

Yes. Call `GET /v1/compliance/activities`, the Compliance API's activity feed, and look for the type `platform_federation_rule_workspace_removed`. Its object is `PlatformFederationRuleWorkspaceRemoved`, and it is recorded when a federation rule is disabled for a workspace. Two required string fields tell you what happened: `federation_rule_id` names the rule, and `workspace_id` is the tagged ID of the workspace where the rule was disabled. The `actor` field shows who did it. To see only these events, filter by type:

```
GET /v1/compliance/activities?activity_types[]=platform_federation_rule_workspace_removed
```